**Q: Some of our agents should ignore links that come from particular custom tools. When I list agents with the Anthropic Terraform provider, where do those exclusions appear, and what limits apply to the list?**

Exclusions appear in the `anthropic_beta_agents` data source at this read-only schema path:

```
items.tools.agent_toolset_20260401.configs.web_fetch.url_sources.client_tool_results.except.tools
```

The list names the tools whose results do not contribute URLs that the `web_fetch` tool may fetch. It holds between 1 and 128 entries, and each entry has a different name. An empty list is rejected. The case where no tool's results are left out is expressed with "all", which sits beside `except` under `client_tool_results`, rather than with an `except` list containing nothing.